A sales call can become follow-up emails, a customer interview transcript can become product requirements, and a week of standups can become a recap. Context from the last meeting can serve as prep for the next one, and call notes can be used to update a CRM, meaning a customer relationship management system. These five tasks, each done inside Claude, are the examples given in the Claude marketplace listing for Read AI, an AI meeting notetaker and meeting intelligence platform.